**Release of all sessions on a restarting Claude Code runner**

A user whose session was released by a restarting Claude Code self-hosted runner picks it up again on a fresh runner by sending another message. A runner-wide release of this kind covers idle and active sessions alike. For a mid-turn session, the runner first lets the turn end and then allows background tasks from that turn up to 60 additional seconds. The trigger is the expiry of the `n` minutes given to `--defer-shutdown-max-min <n>`, available in Claude Code v2.1.238 or later. Self-hosted environments are offered as a public beta on Team and Enterprise plans.